Priya, a technical lead at a logistics firm, is reviewing a junior colleague's Zoom integration. The permission checks are scattered: some run before the Zoom call, some after. She wants one clear order to point to.

The partner-built Zoom plugin for Claude includes an Authorization Patterns reference that lays out an authorization validation flow for an application's own backend. It has four steps, in this order:

1. Check token validity.
2. Validate required scopes, the named permissions an OAuth token carries.
3. Check resource permissions.
4. Execute the operation.

In this sequence the Zoom API is called only in the fourth step, after the token, its scopes and the user's access to the resource have each been checked. The flow is an example for structuring the application's logic and is not Zoom's internal mechanism. Priya asks her colleague to rearrange the checks to follow these four steps.